**Tool search and mid-conversation tool changes both alter which tools Claude sees. We have hundreds of tools, so how do I pick?**

Ask who makes the decision. Tool search is for discovery: Claude finds what it needs in a large library on its own, without every definition loaded into the context window. That suits hundreds of tools where only a few matter for any given request.

Mid-conversation tool changes are for control. Your application decides that the tool set has changed and states it explicitly with `tool_addition` or `tool_removal` blocks. Typical triggers are a mode switch, a resource that became available, or a capability you want to revoke. This feature is in beta on the Claude API (header `inline-tools-2026-09-15` or `mid-conversation-tool-changes-2026-07-01`) and excludes Claude Sonnet 5.